# Troubleshooting: Claude Tag won't use my personal connector in a Slack channel

**Symptom.** You asked Claude Tag for something in a Slack channel that needs a personal connector, meaning a tool on your own claude.ai account. Claude declined the task or left one of the connector's tools unused.

**Cause 1: Claude Opus 5 is off (Enterprise plan).** Claude runs its checks on personal connector tasks on Claude Opus 5. When that model is turned off for the organization, Claude declines any task that needs a member's personal connectors. Running the thread on a different model doesn't help. Other channel work continues, so the pattern to look for is that only personal connector tasks are declined. Ask an Owner or Admin to turn on Claude Opus 5 under **Model access** on the organization's **Models** page at `claude.ai/admin-settings/models`.

**Cause 2: you set the tool to Always ask.** In a channel thread, a tool that you marked **Always ask** yourself is not used at all, and no per-use prompt appears. The same label behaves differently when an Owner applies it for the whole organization: Claude then asks you before each use, in a prompt only you can see. That Owner setting was previously named **Needs approval**. If you see such prompts repeatedly for one tool, an organization-wide **Always ask** would explain them.

**Cause 3: the tool is Blocked.** Claude doesn't use a tool set to **Blocked**. Two parties can set it: you, or an Owner for the whole organization. Check your own permission for the tool first. If you didn't block it, ask an Owner whether the organization did.